Mei builds internal dashboards at a publishing house and is adding a panel that shows what each role in the company's Claude Enterprise organization may do. She has an API key and the address, but she isn't sure where the key belongs in the request.

For the Claude API's List RBAC Role Permissions endpoint, which is open to Claude Enterprise organizations only, the example call carries the key as a bearer token. That means an `Authorization` header containing the word `Bearer`, a space, and then the key:

```bash
curl https://api.anthropic.com/v1/organizations/rbac_roles/$RBAC_ROLE_ID/permissions \
    -H 'anthropic-version: 2026-10-21' \
    -H "Authorization: Bearer $ANTHROPIC_API_KEY"
```

Mei stores her key in the `ANTHROPIC_API_KEY` environment variable and keeps the double quotes around that header, so the shell substitutes the real value before sending.